No money moves until the user has reviewed and confirmed the payment in Melio; Claude's part is to prepare each one. Under that arrangement, a user who is ready to pay can queue one payment or cover multiple bills across different vendors in one go. This is how payments work in the Melio plugin, which is listed on the Claude marketplace and connects a Melio account to Claude.